`AnthropicBedrock`, part of Anthropic's Python SDK, raises an error in version 1.0 when no AWS region is configured. Before this release it defaulted to `us-east-1` in that situation. An application that never set a region and relied on the default has to configure one when it upgrades. The change belongs to Python SDK 1.0, a breaking release that Anthropic advises checking before upgrading.